**Q: My script reads a Claude Tag workspace's settings and writes them back, including `reply_mode: null`. Will that null cause an error?**

Not on a workspace. Through the Claude Tag API, a beta for Claude Enterprise organizations only, sending `reply_mode: null` to a Slack workspace makes no change. A workspace's reply mode, the setting for how Claude takes part in a channel, is always `null` in its JSON, since only channels store one.

A channel that stores no reply mode treats `null` the same way: nothing changes. The case to watch is a channel that does store a mode. There `null` returns `400`, because a stored reply mode can't be cleared.